**Firewall rules with a cloud provider, plus one endpoint for everything?**

*Two quick ones. If Claude Code goes through Microsoft Foundry, can I skip the proxy and firewall work? And can I funnel several providers through one place?*

You can't skip it. Claude Code's proxy and firewall requirements, which make up its network configuration, apply whichever API provider you use, whether that is Microsoft Foundry, Amazon Bedrock, Google Cloud's Agent Platform, Claude Console, or Claude for Teams / Enterprise. For the second question, the option you want is an LLM gateway. It is the choice when you need a single endpoint in front of multiple providers, or when you want centralized logging of requests.